To decide how to rewrite a slow chess-position evaluator, a hobbyist wants the same routine written in C++, Rust and Go, compiled and timed. Setting up three toolchains on his own machine has kept him from starting.

An agent on Claude Managed Agents (beta) can do the experiment in a `cloud` environment, whose sandbox is an isolated Linux container with these compilers pre-installed. For C and C++ it offers GCC 13 and Clang, with make, CMake and Ninja as build tools, so the C++ version can even be compiled twice for comparison. Rust comes as the stable toolchain through rustup, with Cargo. Go is version 1.27, with Go modules.

One limit to plan around: the Rust toolchain provided is the stable one. Self-hosted sandboxes don't receive this set and rely on whatever your worker provides.